**`developerModeEnabled` (Claude Desktop)**

`developerModeEnabled` is a boolean managed configuration key described as "Allow Developer Mode". It first shipped in Claude Desktop v2.37337.1 (2026-10-13). The same name serves as the MDM key for plist or registry deployment. For local-file or bootstrap remote configuration, the JSON form nests the key under `workspace`:

```json
{
  "workspace": {
    "developerModeEnabled": "<boolean>"
  }
}
```